**Q: In Anthropic's TypeScript SDK, a module that isn't documented doesn't count as public API, so I can export my utility from anywhere. True?**

False. According to CLAUDE.md, the contributor guide in the anthropics/anthropic-sdk-typescript repository, anything a user can import without reaching into `src/internal/` or `src/lib/internal/` is public, documented or not. The reason is the package's `exports` map, which exposes every other module. The guide therefore has new things start unexported or in `src/internal/`, and they are made public on purpose. A utility exported from a module outside those two directories is public even if no documentation mentions it.